Sixty days is the window and thirty days is the flag threshold for a contact's activity in a Common Room profile. Claude is told to list what happened in the last 60 days as 3–5 dated bullets, to lead with that material, and to point it out whenever even the newest entry is over 30 days old. These instructions apply to the Recent Activity section of the contact-research skill, part of the Common Room plugin in the anthropics/knowledge-work-plugins repository.